Anthropic's guide "How teams at Anthropic use Claude Cowork" reports on product managers who stack plugins, meaning they layer several in one Claude Cowork session: productivity, data, sales and product. According to the guide, the result is a product requirements document (PRD) written from real data and customer context rather than a generic template. Claude does three things toward that draft. It pulls the usage numbers, it surfaces the relevant customer feedback, and it writes against the PRD structure the team already uses.